A marketing team keeps its briefs in Google Drive and wants Claude to answer questions about them in Slack. Their admin, Farah, is about to sign in with her own Google login because it already sees every folder.

Claude Tag offers two ways to connect Google services: a service-account key, or a sign-in with an account made for Claude. Either one gives the agent a single credential with access to the data that the channel needs. Farah's own login doesn't fit, because a Claude Tag connector authenticates the agent, not a person.

The connector has no setting for which folders Claude reaches; its reach is whatever the connected account can access. Farah therefore shares only the campaign folders with the dedicated Google account, then adds the connector under **Organization settings > Claude Tag > Claude's access**, using her **Owner** role or **Claude Tag Admin** permission.